# Design note: why multi-select enums in MCP changed both the question and the answer

**Context.** In Model Context Protocol (MCP) elicitation, an enum schema describes a fixed list of values for the user to choose from, and the selection travels back to the server. This note follows the reasoning of proposal SEP-1330, created on 2025-08-11. The proposal records the accepted design, while the current MCP specification holds the authoritative requirements.

**Problem.** The earlier `EnumSchema` could express only one selection. That restriction covered elicitation and would have carried over to any schema object adopting `EnumSchema` in the future. Yet asking a user to select several entries is common. A second problem sat in the same schema: titles for enumerated values were added by non-standard means, through `enumNames`.

**Change on the schema side.** SEP-1330 split enums by the number of allowed selections. A single-select schema serves a field where only one value can be chosen, which a UI shows as radio buttons. A multi-select schema serves a field where more than one value can be chosen, which a UI shows as checkboxes. The multi-select schemas were added alongside the single-choice ones rather than in their place.

**Change on the response side.** Several selected values need a way to reach the server. For this purpose, the proposal added array as an `additionalProperty` type in `ElicitResponse`.

**Standards.** The proposal also called for deprecating `enumNames` and using JSON Schema-compliant patterns instead. Its new schemas were validated against the JSON specification.